**Q: Power BI Skills - Automations.app is just one big Power BI skill, right?**

No, it bundles several. The Claude marketplace listing for the Power BI Skills - Automations.app plugin names six skills under "What's included":

- `power-bi-dax-measures`, for drafting and debugging DAX measures
- `power-bi-incremental-refresh`, for planning incremental refresh policies
- `power-bi-metric-reconciliation`, for reconciling reports with source exports and a metric contract
- `power-bi-performance-diagnostics`, for diagnosing slow reports
- `power-bi-power-query`, for reviewing Power Query M transformations
- `power-bi-refresh-triage`, for diagnosing semantic-model refresh failures

Each name starts with `power-bi-` and ends with the task area that the skill handles. Two of the six concern refresh: one plans incremental refresh policies, and the other diagnoses refresh problems.